**So if I'm the clinician checking clinical-note-extract results, I shouldn't have to go back through the whole note for every field?**

Right, and the span column is the reason. In the review table produced by the clinical-note-extract skill, from Anthropic's anthropics/healthcare repository, a span is the verbatim text from the note that a value came from. The skill says this column lets a reviewer accept or reject each row without re-reading the note. Take the sample row for `fev1_percent_predicted`: the value is 47 % and the span is "FEV1 47% of predicted". A reviewer compares the two cells and decides on that row, then moves to the next one.